# Code review: a Python client for Claude Models on Google Cloud (Anthropic managed)

The pull request moves a script from the Claude API to Claude Models on Google Cloud (Anthropic managed), using the beta Python client.

```python
from anthropic import AnthropicGoogleCloud

client = AnthropicGoogleCloud(
    project="my-project-id",
    workspace_id="wrkspc_01AbCdEf23GhIj",
)

message = client.messages.create(
    model="claude-opus-5-6",
    max_tokens=1024,
    messages=[{"role": "user", "content": "Hello, Claude"}],
)
```

**Import and constructor: approved.** Porting a Claude API sample means replacing those two lines, and the `client.messages.create` call to Claude Opus 5.6 needs no edits.

**Hardcoded settings: please reconsider.** Your description says staging will select its own project by exporting `ANTHROPIC_GOOGLE_CLOUD_PROJECT`. That won't take effect, because a value passed at client creation wins over the environment variable. To let each deployment decide, construct the client as `AnthropicGoogleCloud()`. It then reads `ANTHROPIC_GOOGLE_CLOUD_PROJECT`, tries `GOOGLE_CLOUD_PROJECT` second, and finally uses the project reported by Application Default Credentials if the credential type carries one. Each project has its own Anthropic organization, so staging should export its own `ANTHROPIC_GOOGLE_CLOUD_WORKSPACE_ID` too.

**Location: no change needed.** You asked whether `ANTHROPIC_GOOGLE_CLOUD_LOCATION` picks where the model runs. It doesn't, as the location and the place of inference are separate. Keep the default, `global`. US-only inference is requested with `inference_geo: "us"` on every request.

**For teammates porting this to other languages,** the explicit settings have these names:

| Language | Project | Workspace ID |
| --- | --- | --- |
| Python | `project` | `workspace_id` |
| TypeScript, PHP | `project` | `workspaceId` |
| Go | `Project` | `WorkspaceID` |
| Java | `.project()` | `.workspaceId()` |
| Rust | `.project()` | `.workspace_id()` |
| C# | `GoogleCloudClientOptions.Project` | `GoogleCloudClientOptions.WorkspaceId` |